Priya writes a newsletter about home coffee roasting and keeps switching between Claude Desktop, where she drafts, and a browser full of Reddit tabs, where she reads what hobbyists are arguing about. She wants to look at those discussions from the same window she writes in.

Reddit MCP Buddy is made for that. It is a plugin listed in the Claude marketplace on claude.com, and its listing describes it as a way to "Browse Reddit directly in Claude Desktop." The listing names three main activities: searching posts, analyzing users and exploring communities. Priya could search for posts on roasting, look at an active commenter's profile, and explore the communities where the topic comes up.

To get it, she opens the Reddit MCP Buddy page in the Claude marketplace and uses the "Add to Claude" button.